Community-run Claude workshops were something Anthropic said it would be announcing in the weeks after the fall release of Claude for Small Business. Their hosts had been prepared that summer at dedicated events in New York City and San Francisco, called "Train the Trainer" and put on by Tenex and Anthropic. The hosts trained at those events are known as Approved Claude SMB Trainers.